**`invalid_grant` from an authorization server in Claude Tag**

`{"error":"invalid_grant"}` is the typical answer when an authorization server connected through Claude Tag's federated agent access rejects the grant. The server's log shows a `POST` to the token endpoint answered with a 4xx status, while Claude reports `injection failed` with HTTP 502. It means the server did not accept Claude's identity token as a JWT bearer assertion. Claude doesn't read `error_description`, so write the details of the rejection to your server's log, not to the response.